A developer who wants a list of every Zoom Quality Management API endpoint, copied from Zoom's own API Hub OpenAPI document, can find one inside Anthropic's knowledge-work-plugins repository on GitHub. The list belongs to the partner-built Zoom plugin, a Claude plugin for planning, building and debugging Zoom integrations. Within that plugin's rest-api skill, the reference that describes itself as the authoritative inventory for this product area is named `quality-management.md`.